Bedrock's invocation logging service lets you log the prompts and completions tied to your Claude usage on Amazon Bedrock. Anthropic's recommendation is to log activity on at least a 30-day rolling basis, for two purposes: understanding your activity and investigating any potential misuse. Enabling the service does not open your content to anyone at either company, as neither AWS nor Anthropic gains any access to it.